An insurance carrier sends its claims-triage agents' model traffic through an outbound proxy that accepts only approved headers and body fields. The approved list dates from release 0.16.0 of self-hosted Claude Managed Agents. A separate team owns that list, and the upgrade engineer needs to know exactly what to request.

For an upgrade from 0.16.0 or earlier, a proxy that filters requests to the Claude API has to allow two things:

* the `anthropic-beta` header
* the `thinking.block_binding` field

Without them, model calls from the new release can fail. The engineer files a change naming both items, one for the header list and one for the field list.

If the proxy's owners can't approve them, there is a fallback within self-hosted Claude Managed Agents. The engineer turns off earlier thinking instead of changing the proxy.